"Tying it all together" is a lesson in AI Fluency for Small Businesses, a course on Claude Academy. Its video runs 10 minutes and brings together all four dimensions of the 4D Framework: Delegation, Description, Discernment and Diligence. The video uses them to build a practical workflow automation for common small business tasks. By the end of the lesson, learners should be able to apply the four dimensions together to create a repeatable workflow augmented with AI.